**What tools does the Kapture plugin expose?**

Kapture Browser Automation, the Claude marketplace plugin that controls web browsers through the Model Context Protocol (MCP) using Chrome DevTools, provides 21 tools. In the order of its listing, they are:

- `list_tabs`
- `tab_detail`
- `navigate`
- `back`
- `forward`
- `reload`
- `show`
- `click`
- `hover`
- `focus`
- `blur`
- `fill`
- `select`
- `keypress`
- `screenshot`
- `dom`
- `elements`
- `elementsFromPoint`
- `console_logs`
- `new_tab`
- `close`

The naming is not fully uniform. Most names are single lowercase words, four use underscores (`list_tabs`, `tab_detail`, `console_logs` and `new_tab`), and `elementsFromPoint` is the only one of the 21 written in camel case.